# Wildcard permission rules in Claude Code

A wildcard permission rule is a pattern in Claude Code's settings, such as an entry under `permissions.allow` in `.claude/settings.json`, meant to cover more than one command. When such a rule doesn't match, build it incrementally. Approve the commands interactively first, check what got written to settings, and only then generalize those entries into a broader pattern.